A launch checklist for a construction bid estimator was copied from a partner company's. It lists DNS records, review waiting time, and a freeze on edits after release. The partner buys prepaid credits, while this team receives invoices from Anthropic for its API usage. Which items still belong?

On Claude Platform, that arrangement is invoiced billing. It changes three things for a Linked billing app, the beta OAuth app type that customers link their organizations to:

1. Publishing skips Anthropic's review, so the app goes live when it's published.
2. No domain proof and no homepage are needed, and the redirect URI rule doesn't apply.
3. Changes to the live app save without a domain check, confirmation, or review.

Some items stay on the list. The app starts in testing, with test users and caps of $50 USD or less, and client authentication must be set up before publishing.